**Contextual retrieval with documents larger than the context window**

Contextual retrieval, in which Claude writes a snippet placing each chunk within its document, remains usable when the document is too large for Claude's context window. The context window is the amount of text that fits in one request. The fix is to send a reduced context in place of the full document. It has two parts: a few chunks from the start, which often hold summaries or abstracts, and the chunks immediately before the one being contextualized.